**The `command:<name>` keybinding action in Claude Code**

`command:<name>` is a Claude Code keybinding action that runs the slash command `/<name>`. It has no key by default, so it needs an entry in `~/.claude/keybindings.json`. The example places `command:compact` in a block for the `Chat` context, the main chat input area, which makes `Meta+G` run `/compact`.

```json
{
  "bindings": [
    {
      "context": "Chat",
      "bindings": {
        "meta+g": "command:compact"
      }
    }
  ]
}
```